Jun is choosing which Claude model a new GitHub Actions job in the anthropics/claude-code repository should use. An older model seems good enough for the simple task, and the step already passes `--permission-mode auto` in `claude_args`, so he assumes the model makes no difference to safety.

The repository's CLAUDE.md says it does. Auto permission mode is one of the protections for jobs that call Claude: a tool call that needs permission and is not covered by the allowed tools runs only if Claude Code's safety review passes it. CLAUDE.md says to use `claude-opus-4-6` or a newer model, because on an older model Claude Code falls back to its default permission mode. With an older model, Jun's flag would be present while the step ran under the default mode, so he picks `claude-opus-4-6` or something newer.